Sessions in a Claude Code self-hosted environment (a public beta for Team and Enterprise plans) execute model-directed code, so files that the runner itself executes must sit out of their write reach. That covers the helper programs the runner's git launches during a clone or fetch, along with every key or file passed on their command lines. The programs concerned are the ones you set in `GIT_SSH_COMMAND` or `GIT_ASKPASS`.